Part II of the end-to-end 4D (Delegation, Description, Discernment, Diligence) workflow exercise in Claude Academy's AI Fluency for K-12 Educators course is "Run the full workflow." The educator works through a chosen task with AI and takes notes along the way. The notes cover what they asked AI to do, how they framed it, and whether they revised the prompt; what the output got right and what was wrong, thin, or missing; what they kept, changed, or threw out and why; and what they added that only they could provide.